Screenshots of spending pages are how a recipe-app team currently tracks what Claude costs them. Someone captures the figures each Friday and retypes them into the team's budget tool. The company builds its cooking assistant in a Claude Console organization, the kind used with the Claude API, and its editors work in a Claude Enterprise organization, the kind used for apps such as claude.ai.

The Usage and Cost Analytics API replaces the retyping. It reports token usage and cost, and it does so for Claude Console organizations and Claude Enterprise organizations alike, so one API covers both halves of the team's report.

The developer starts by getting an admin credential, an Admin API key or token. A scheduled job can then call the Usage and Cost Analytics API and write the results into the budget tool.